**How the Monitor tool receives events**

Claude Code's Monitor tool, which runs background watches, gets its events in one of two ways. For most watches, Claude writes a small script, runs it in the background, and receives each line of output as it arrives. The second way applies to a server that already pushes events over a WebSocket: Claude can connect to that server directly and skip writing a polling script.